**Container timers: checkpoint, expiry and `expires_at`**

A container, the sandbox behind the Claude API code execution tool, is governed by two timers. The first counts inactivity: after about 5 minutes the container is checkpointed, and a request that carries its ID restores it. The second counts from creation: at 30 days the container expires and can no longer be reused. Responses also report an `expires_at` timestamp in the top-level `container` object, but it is a shorter rolling value that doesn't show the 30-day limit.